**Reference note: the four states of a payment card on a paid Claude plan**

A card associated with a web-purchased Claude Pro, Max, or Ultra subscription can be in one of four situations. They differ in whether the card can be charged and in how it is managed.

**Default.** This is the card charged for renewals. To promote a saved card to this role, open the three-dot menu (More actions) beside it in Settings > Billing and select "Set as default".

**Saved, but not default.** A card reaches this state when it has been replaced: changing the card on the subscription leaves the previous one stored, and it usually remains visible among the payment methods until removed. Another card can also be saved with the "Add payment method" button on the same page. Being non-default does not rule out a charge. Depending on the account, a saved card may be billed if the default card is declined, so any card that should not be used needs to be removed.

**Removed.** After removal from Settings > Billing, a card plays no part in future renewals or in auto-reload. Adding the card back is what makes it usable again.

**Stored but not listed.** Certain cards used in the past may be absent from the list while remaining on file with Anthropic's payment processor. Having one of these deleted means contacting the support team. The support team is also the route when an account has a single card and the subscriber needs it removed.